The `anthropic-ratelimit-requests-remaining` header reports the Compliance API budget left in the current window, and a scheduled poller of the Activity Feed should watch it and slow down before the budget runs out. The shared limit is 600 requests per minute per parent organization, so plan the combined rate of all keys, linked organizations and concurrent workers to stay below it.